**Q: I've had to rewrite prompts after model upgrades before, so I'm curious. What made Matillion settle on Claude, and was upgrade stability part of it?**

It was one of the stated reasons. Anthropic's Matillion case study says that stable performance across model versions let Matillion upgrade to newer Claude releases without re-engineering its entire prompt architecture. Matillion also cited strong reasoning and tool-calling: in its testing, Claude selected the right tools and sequenced complex operations, which is critical for autonomous data pipeline management. Another reason was consistent behavior, as the team found that it never had to "fight" the model to achieve the outcomes it wanted. These are Matillion's observations from its own work, and the case study doesn't tie them to named Claude versions.